**Decision guide: filing a difficult email under the inbox-manager triage rules**

The inbox-manager skill in Anthropic's Small Business plugin tells Claude to file each email as "Needs you" (the owner must act), "Drafted" (a reply awaits approval) or "Handled" (reported only as a count). These questions settle the harder cases.

**Does the owner personally have to do something?** Only such items belong in "Needs you." The qualifying signals are an owner-only decision, money moving, an unhappy customer, a hard deadline, a commitment already promised, a legal or regulatory matter, and changed payment details.

**Have payment details changed?** New bank or remit-to information, an urgent wire request or a lookalike sender domain sends the email to "Needs you." No reply is ever drafted for it, and it should be verified by phone.

**Does the thread hold both a receipt and a question?** The question wins. Mail is bucketed by what the owner has to do, not by what the email mostly is.

**Is it a newsletter from a real person the owner knows?** It is still "Handled," because the relationship does not make it actionable.

**Has someone else at the business already replied?** Claude is told to leave the thread alone and note it. A reply underneath a colleague's looks disorganized and undercuts the person who handled it.

**Is the email impossible to classify?** It goes in "Needs you," and Claude is told to say plainly that it was unsure. The triage rules give the reason in one sentence: "Under-filing is cheap; over-filing loses a customer."